A Rust program that needs to upload, download, list or delete files on the Claude API can do so without adding any beta header to its requests. The Anthropic Rust SDK groups this work, known as the Files API, behind one accessor on the client: `client.files()`. Every file operation starts from that call, including `upload`, `download`, `list`, `retrieve_metadata` and `delete`.